**Q: First time doing this. What do I need on the tagging side before a report by project tag will work, and where do I find the "key"?**

Three things are needed for Usage and Cost Analytics API reports by project tag (beta, Claude Enterprise only):

1. Access to project tags, the key-value labels on claude.ai projects.
2. Projects that carry the tag. Set it in claude.ai or through the Admin API.
3. The tag key.

You derive the key from the tag's name. Go to the tags page under **Organization settings** in claude.ai (claude.ai/admin-settings/tags), take the name, make it lowercase and put an underscore in place of each space. A tag named **Cost code** has the key `cost_code`. Besides these, the request needs an Analytics API key with the `read:analytics` scope.